Voice mode and dictation in Claude don't leave audio with Anthropic by default. Speech is converted to text, the recording is deleted, and the text is saved in the user's chat history. That text falls under the same privacy settings as the rest of the user's chats. If the user has chosen not to share chats with Anthropic to improve Claude, that choice holds for text that came from speech too.